**Walk me through it step by step: a tool call starts, the MCP server needs more info from the user via a form. What messages go back and forth?**

Form mode elicitation in the Model Context Protocol (MCP), specification version 2026-07-28, runs as a request followed by a retry:

1. The client sends a request, for example `tools/call` with id 1.
2. The server finds it needs more information and replies with an `InputRequiredResult` containing an `elicitation/create` request in form mode.
3. The client presents its elicitation UI, and the user provides the requested information.
4. The client sends `tools/call` again under a new id, 2, with the user's response included.
5. The server returns the result for id 2.

The retry carries a different id from the first call. Before sending, the client must let the user review and modify the responses.